# What `anthropic.content.truncated` tells you

`anthropic.content.truncated` equal to `true` means that an OpenTelemetry span's content went over the content limit and was shortened by the Anthropic SDK or the Claude API. What was removed depends on the kind of span. On a request span, the system prompt and the earliest messages are the first to go. On a tool span, blocks are removed from the end of the tool's result. The limit concerns Full content mode, in which spans hold prompts and responses.